**What does complianceReviewItems.get expose?**

*Before making someone a Claude Admin on Claude Models on Google Cloud (Anthropic managed), I went through the role's permissions and found `complianceReviewItems.get`. What would they see with it?*

They could read the prompts and responses of flagged messages. The permission belongs to the Safety Cases API and authorizes this route:

```
GET /v1/compliance/review/items/{id}
```

Its scope is organization-wide, reaching every workspace in your organization rather than a single one. Of the three predefined roles, `roles/claude.admin` alone includes it. Despite being a `get` permission, it isn't part of `roles/claude.viewer`, and `roles/claude.user` lacks it too.